**An interrupt in a session with async tools**

An interrupt of the agent, in a Claude Managed Agents (beta) session with async tools, makes the server end the open scripts, the programs through which the agent calls its tools. Their open calls are closed along with them, including calls that were waiting for your answer. This matters most after a turn has stopped, because most stops don't end scripts. The scripts go on working with no time limit, the thread's status remains `running` while they do, and runtime accrues. Interrupting is how you end them.